Before letting an assistant near her email, an interior designer asks whether it might promise a client a delivery date under her name without her seeing it. The inbox-manager skill in Anthropic's Small Business plugin tells Claude never to send replies before the owner answers the approval prompt, the question at the end of its email digest that asks whether to send all drafts or review them one at a time.

The skill draws the line between drafting and sending on purpose. Drafting is automatic because it saves the owner the hour of writing. Sending is not automatic, because every reply carries the owner's name and becomes a commitment they will be held to.